A legal operations manager keeps forgetting to check whether the community has published new add-ons for her team's AI tools, or revised the ones already out. She wants the news to come to her. In the Legal Builder Hub plugin, part of Anthropic's claude-for-legal repository on GitHub, the scheduled agent registry-sync does this job.

The agent monitors the plugin's watched registries, which are GitHub collections of community legal skills, for skills that are new or updated. It posts notifications according to her update preferences, and its default cadence is weekly. Because it runs on a schedule, she does not have to invoke a command.

One prerequisite affects where the news lands. Slack notifications from registry-sync require a Slack MCP server configured in her environment. Without one, the agent writes its digest to a file.